**Q: On Windows my only Claude Code policy lives in the `HKCU` hive. That counts as policy, so setting `allowModsToOverrideDenyRules` there should work, shouldn't it?**

It won't be taken. The sec-default mod accepts that option, which lets a person's plugins override deny rules, only from a policy an administrator composed. Where the only policy is a document the person can write themselves, as the Windows `HKCU` hive is, the option is not taken from it. The same applies to a remote policy that the server has not yet confirmed this session. Such a policy is not ignored altogether: it still holds what it holds, but it grants nothing.